`onSessionLeave` and `onUserShareStatusChanged` are two `IZoomVideoSDKDelegate` callbacks whose Zoom Video SDK 2.4.12 signatures are recorded in the Zoom plugin's video-sdk/linux skill. In 2.4.12, `onSessionLeave()` and `onSessionLeave(ZoomVideoSDKSessionLeaveReason reason)` both exist. `onUserShareStatusChanged` takes an `IZoomVideoSDKShareAction*` instead of the pair `ZoomVideoSDKShareStatus, ZoomVideoSDKShareType`. The skill presents these as examples from 2.4.12 that must always be verified against current SDK headers.

```cpp
virtual void onUserShareStatusChanged(IZoomVideoSDKShareHelper*, IZoomVideoSDKUser*, IZoomVideoSDKShareAction*) override {}
```